**Creating an environment directly on the Claude API**

To create an environment from a shell using an Anthropic API key, a developer puts the key in `ANTHROPIC_API_KEY` and sends it as `Authorization: Bearer $ANTHROPIC_API_KEY`. The request also declares a JSON body, sets the API version to `2026-10-21`, and opts into the beta `managed-agents-2026-04-01`. The headers look like this in curl:

```bash
-H 'Content-Type: application/json' \
-H 'anthropic-version: 2026-10-21' \
-H 'anthropic-beta: managed-agents-2026-04-01' \
-H "Authorization: Bearer $ANTHROPIC_API_KEY"
```

The POST goes to the beta Create Environment endpoint at `https://api.anthropic.com/v1/environments`.